A combination, in Claude's beta Usage and Cost Analytics API, is one set of values for the dimensions listed in `group_by[]`, and each row reports one of them. Grouping by `service_tier` alone, without time buckets, gives a row per tier covering the whole range. Dropping both `group_by[]` and `time_bucket_width` leaves nothing to split on, so one row totals the full range, as in this Python SDK call:

```python
import anthropic

client = anthropic.Anthropic()

rows = client.beta.organization.analytics.usage.list(
    starting_at="2026-09-01T00:00:00Z",
    ending_at="2026-10-01T00:00:00Z",
)

for row in rows:
    print(row.usage.total_tokens)
```